**How do I give a Claude Managed Agents session access to two GitHub repos at once?**

List each repository separately. When you create a session in Claude Managed Agents (beta), you pass a `resources` array, which describes what gets mounted into the session's sandbox. In the C# and Go SDKs the field is spelled `Resources`. Put one object of type `github_repository` in that array for every repository you want cloned. Settings are per entry: each object has its own `url`, its own `mount_path` (the directory under `/workspace` where the clone lands) and its own `authorization_token` (the GitHub token used to clone and push). Two repositories mean two entries, and three repositories mean three.